# Message Batches API: Claude Platform's batch processing

Message Batches API is the name of the interface that provides batch processing on Claude Platform. A developer hands it many Messages requests in a single submission, and the system works through them asynchronously. That replaces the pattern of sending one request and receiving its response right away. Costs drop by 50 percent and throughput goes up. The API suits jobs where the volume of requests is large, cost efficiency is a goal, and no immediate answer is required.